An agency builds back-office assistants for clients with very different stacks: a hotel group on C#, an insurer on Java, and shops on PHP, Ruby and Rust. Each client has an internal tool server using the Model Context Protocol (MCP), and the lead developer is writing a setup checklist.

To wrap such a server as custom tools (tools your own code runs) in Claude Managed Agents (beta), an MCP SDK goes in alongside the Anthropic SDK:

| Language | Install |
| --- | --- |
| C# | `dotnet add package ModelContextProtocol` |
| Java | `com.anthropic:anthropic-java-mcp` |
| PHP | `composer require mcp/sdk` |
| Ruby | `bundle add mcp faraday event_stream_parser` |
| Rust | `cargo add rmcp --features client,transport-streamable-http-client-reqwest` |

One limit belongs on the checklist: `EnvironmentWorker`, the SDK's prebuilt worker for serving tools in a self-hosted sandbox, exists only in the Python, TypeScript and Go SDKs.